Ingrid corrected Claude Code on Monday, saying she prefers small commits with short messages. She works on the same repository in two worktrees and has been keeping a scratch file of such corrections to paste in again wherever she starts a session.

Auto memory in Claude Code covers this. It consists of notes that Claude writes for itself based on her corrections and preferences. The notes are usually stored per git repository under `~/.claude/projects/`, and they are shared across worktrees, so both of her working copies draw on the same notes.

Auto memory is the Claude-written counterpart to `CLAUDE.md`. The difference is authorship: Ingrid writes `CLAUDE.md` herself as instructions for Claude, while Claude writes the auto memory notes.